**Administrator prompt before a Claude Desktop update on a Mac**

When macOS asks a standard user for an administrator's name and password before Claude Desktop updates, check how the app got onto the Mac. Two install histories cause the prompt: a `.pkg` from before version 7.37095.0, and a `.dmg` copy that sits in `/Applications`. Both have the same remedy in a third-party (3P) deployment. While the app isn't running, use your MDM to deploy the `.pkg` of Claude Desktop 7.37095.0 or later, choosing one that is no older than the installed app.